The human-approval broker in Claude Science, Anthropic's local application for scientific analysis, gates thirteen kinds of agent action. These include code execution, network grants, host file access, deletions, Model Context Protocol (MCP) tool calls, remote compute dispatch, and skill persistence. Each request surfaces as a single approval card with three choices: allow once, for this project, or always. Every decision can later be reviewed or revoked from one permission screen.